The clinical-trial-protocol skill in Anthropic's anthropics/healthcare repository gives Claude an example abbreviation list, and its regulatory entries include the following. IDE stands for Investigational Device Exemption, IND for Investigational New Drug, PMA for Premarket Approval and IFU for Instructions for Use. CFR is the Code of Federal Regulations, GCP is Good Clinical Practice and ICH is the International Council for Harmonisation. IRB means Institutional Review Board, ICF means Informed Consent Form and HIPAA means Health Insurance Portability and Accountability Act. These entries are examples, and each protocol gets its own complete list.